Ravi runs a Claude Code plugin marketplace and extended a vendor's plugin from his listing, adding a skill and a `PostToolUse` hook. The skill appeared alongside the vendor's skills, but the vendor's own `PostToolUse` hook stopped running.

This follows the merge rules for a plugin that has a `plugin.json` manifest when its marketplace entry leaves `strict` unset or sets it to `true`. Claude Code loads the manifest and appends the entry's `commands`, `agents`, `skills`, `outputStyles`, and `themes`.

Hooks merge by event instead. The entry's matchers for an event replace the manifest's matchers for that same event, while events that only the manifest declares keep theirs. To run both hooks, Ravi includes the vendor's `PostToolUse` matchers next to his own in the entry's `hooks`.